You can ask Claude to change an installed plugin, which is a package of skills, MCP connectors, commands and agents. In claude.ai or the Claude desktop app, open the plugin, open its menu, and check for the entry that starts a conversation with a prompt about changing it. That entry is named **Edit with Claude**, and it's usable only where the menu shows it. A plugin from one of your organization's own marketplaces won't have it.